**Two errors while attaching buckets through the Admin API: `storage_not_attachable` and `storage_profile_mismatch`. What's the difference?**

Both come from attaching a customer-owned bucket to a workspace under Enterprise Frontier Safeguards (beta), and both appear in `error.details.error_code`.

`storage_not_attachable` points to one of two causes. Either the bucket hasn't been activated, or `external_storage_id` doesn't name External Storage (Anthropic's record of a bucket) in your organization. Activate the bucket or correct the ID, then resend. If the `message` gives some other reason, contact your Anthropic account team.

`storage_profile_mismatch` concerns user profiles. The bucket and the workspace need to have the same user profile, or neither may have one. Follow the instructions in the `message` to resolve it.